**Placeholder graphics in Canva autofill: the canva-creator skill's account**

The canva-creator skill is one of the skills in Anthropic's small-business plugin, published in the anthropics/knowledge-work-plugins repository on GitHub. Its reference file, gotchas.md, catalogues the skill's common failure modes and illustrates them with bad and good examples. Several entries concern one problem: autofill, the step that fills a Canva template with content, can produce a design that shows stock filler instead of the owner's material.

The first case is email. According to the file, autofilling a Canva email template puts placeholder graphics, such as stock landscapes and blank rectangles, into service-grid tiles, and the variation thumbnails fail to render in chat. The skill therefore keeps emails text-only and forbids any Canva design for an email row, even one offered "just to give you a visual reference" or as a template preview.

The second case is the multi-image social template. Instagram carousels and product grids can have 3 or more image slots, and a slot left unfilled silently renders Canva's stock landscape of clouds and green hills. The design looks complete until the owner opens it. Because email rows skip Canva altogether, this warning covers social templates only.

The third case is the job status. An autofill job that returns `status: success` shows only that Canva accepted the request and produced a design. When an `asset_id` was empty, stale or wrong-typed, the job reports success anyway and the design carries default placeholder graphics. The file says the only way to know is to look at the rendered output, which means exporting the design and inspecting it.